# A Release in Sequence: The /deploy-checklist Template from Start to Finish

The `/deploy-checklist` skill in the Engineering plugin of Anthropic's knowledge-work-plugins repository produces a Markdown checklist headed with the service or release name, the date and the deployer. Three of its four sections follow a release through time. The fourth, Rollback Triggers, lists conditions for reverting.

**Stage 1, Pre-Deploy.** Seven items come before anything ships. All tests must be passing in CI (continuous integration), the code must be reviewed and approved, and the release must have no known critical bugs. Two items apply only when relevant: database migrations are tested, and feature flags are configured. The last two items confirm that a rollback plan is documented and that the on-call team has been notified.

**Stage 2, Deploy.** The template orders five steps:

```markdown
### Deploy
- [ ] Deploy to staging and verify
- [ ] Run smoke tests
- [ ] Deploy to production (canary if available)
- [ ] Monitor error rates and latency for 15 min
- [ ] Verify key user flows
```

Staging and smoke tests precede production. A canary rollout, which exposes a release to part of production first, is used only if one is available. After the production step come a 15-minute watch on error rates and latency and a check of key user flows.

**Stage 3, Post-Deploy.** Four items finish the release. The deployer confirms that metrics are nominal, updates the release notes or changelog, notifies stakeholders, and closes the related tickets.